**Rewind in Claude Code**

Rewind is the Claude Code feature that takes a session back to a checkpoint, a point you can revert to. Each prompt you send creates one. When Claude heads down the wrong path, rewinding means you don't have to prompt your way back out. To open the rewind menu, double-tap Escape while the prompt is empty.